**Finding Claude's answer when it has run code**

A developer reading a Messages API response for Claude's conclusion should look past the commands, because the commands Claude ran appear first and the answer comes after them. For a question such as whether any of 12 pump stations exceeded its design capacity, the finding sits behind the commands that analyzed the CSV files. This ordering applies to responses from the code execution tool, which runs Claude's Python in an Anthropic-hosted container.